A unit test in a parking-permit chatbot asserts that the Claude API error type `invalid_request_error` always comes with status 400. A reviewer flags the assertion as too strict, and the reviewer is right.

The usual pairing is 400 with `invalid_request_error`, which signals an issue with the format or content of the request. The Claude API might also use that type for other 4XX status codes, namely those outside its listed ones (400, 401, 402, 403, 404, 409, 413 and 429). The type alone therefore does not reveal the status.

Recording both values, along with the message, keeps the handler accurate. This Python line works on the parsed error body:

```python
print(status, body["error"]["type"], body["error"]["message"])
```

The message matters for a 400 too, since that status is also returned when usage reaches a spend limit that you set.